**Filling in a platform compatibility table for Anthropic's SDK tool runner. Which rows get a check mark, and is it out of beta anywhere?**

Seven rows get a check mark, and every one of them is beta. The tool runner is the SDK feature that executes tools when Claude calls them and manages the agentic loop. Its supported platforms are:

- Claude API (beta)
- Amazon Bedrock (beta)
- Amazon Bedrock (bedrock-runtime) (beta)
- Claude Platform on AWS (beta)
- Claude Models on Google Cloud, Anthropic managed (beta)
- Claude Models on Google Cloud, Google managed (beta)
- Microsoft Foundry (beta)

Give the two Google Cloud forms separate rows, and do the same for the two Amazon Bedrock entries, since each is a distinct supported platform.